Chen copied context settings from a tutorial into his real-estate listing agent on the Claude API. His agent makes many small lookups, unlike the tutorial's few huge reads, and the copied thresholds never seem to fire at a useful moment.

Compaction (summarizing the conversation) and tool-result clearing (dropping old tool output) are both tunable. Their knobs include trigger thresholds, custom instructions and which tools to exclude. Default behavior is a starting point; production settings depend on what the agent does and how its context grows.

This Python config shows where some knobs sit, using demonstration values Chen should replace after measuring his own growth pattern:

```python
betas = ["context-management-2025-06-27", "compact-2026-01-12"]
context_management = {
    "edits": [
        {
            "type": "clear_tool_uses_20250919",
            "trigger": {"type": "input_tokens", "value": 200_000},
            "keep": {"type": "tool_uses", "value": 6},
            "exclude_tools": ["memory"],
        },
        {
            "type": "compact_20260112",
            "trigger": {"type": "input_tokens", "value": 180_000},
        },
    ],
}
```